**New symbols at the start of Claude Code dialog messages. Meaning?**

They show the type of message. Since Claude Code 2.1.326, errors, warnings and confirmations in many dialogs start with ✘, ⚠ or ✔, in that order: ✘ for an error, ⚠ for a warning and ✔ for a confirmation. The changelog says "many dialogs", so some may not carry a symbol.

That release also made loading lines, status rows, counts and durations look and read more alike. Settings that are either enabled or disabled now read `on` / `off` in three places: `/config`, `/memory` and auto mode setup.